A quiz-grading service asks Claude Sonnet 5.5 for scores as JSON in the prompt, because structured outputs aren't an option for it. Replies often show the marking first and the JSON afterward, so parsing fails.

Extracting the last JSON value solves most of this:

1. Count the Claude API response as failed if `stop_reason` is `"max_tokens"`.
2. Read the `text` blocks only.
3. At each `{` or `[`, attempt to parse a JSON value.
4. After a successful parse, resume scanning where that value ends, so nested values aren't counted separately.
5. Keep the final value found.
6. Confirm that the expected fields are present, and retry once if they aren't.

If the answer is several consecutive values, keep the last run separated only by spaces, commas or line breaks. In testing on Claude Sonnet 5.5, this approach made almost every response usable and left accuracy unchanged.